**I skimmed the Contact Center web example in the Zoom plugin for Claude, and I think `ensureState` resets an engagement's notes every time it runs. Is that what happens?**

No, existing state is left alone. The example keeps app state in a JavaScript `Map` named `stateByEngagement`, keyed by engagement ID, and records the active engagement in `currentEngagementId`. The helper creates the default entry `{ notes: "", formDraft: {} }` only when the map has nothing for that ID, and then returns the entry:

```javascript
const stateByEngagement = new Map();
let currentEngagementId = "";

function ensureState(id) {
  if (!stateByEngagement.has(id)) {
    stateByEngagement.set(id, { notes: "", formDraft: {} });
  }
  return stateByEngagement.get(id);
}
```

Calling `ensureState` a second time with the same ID returns the stored object, with its `notes` and `formDraft` unchanged.